The `/ip-legal:clearance` skill in Anthropic's claude-for-legal repository supplies trademark confusion frameworks for the US, EU and UK only. If the intake includes any other jurisdiction, Claude is instructed never to apply US doctrine silently. It is to tell the user that it lacks that jurisdiction's framework and that the US test would give "a wrong answer that looks right." It then offers three options: search for the applicable standard, route the question to a trademark specialist in that jurisdiction, or note the jurisdiction as out of scope.